**Sample requests scattered in a notes app**

Hana, a DevOps contractor, has collected sample AWS requests in a notes app and copies them one at a time into her Claude prompt. She wants them in a form that a script can loop over, and she is unsure how much structure each entry needs.

The Claude Academy course "Claude with Amazon Bedrock" keeps the shape small. Its prompt evaluation dataset, the set of input examples fed into a prompt, is a JSON array of objects, and each object has a `"task"` key holding a task description:

```json
[
  {
    "task": "Create a Python function to extract the AWS account ID from an ARN"
  }
]
```

Hana can turn each note into one such object. During evaluation, every test case is combined with the prompt and sent to Claude.